**Q: When is Anthropic's webinar on agent security, and who's presenting?**

Anthropic scheduled the webinar "How Anthropic secures its agents" for January 20, 2027, from 11:00 AM to 12:00 PM PT, with John Lopus and Liam Plambeck as presenters. The session was to look at how Anthropic puts its security assumption, that any single layer can fail, into practice, both in its products and in its own engineering. After that, the presenters planned to turn the material into concrete steps that attendees could apply to their own agents.